"AEO Skills: AI Visibility Audit and Reports" is a plugin in the Claude marketplace, made by Atlan. AEO stands for answer engine optimization. The plugin is filed under three categories: Marketing, APIs and Websites. Its developer tier is Verified, which on the marketplace means that the plugin comes from a developer whose identity Anthropic has verified.